Aiko is writing a new endpoint that looks up one Zoom user, and she wonders how her handler gets the credentials without fetching them itself. In the Zoom plugin's S2S (Server-to-Server) OAuth with Redis example, part of anthropics/knowledge-work-plugins, the `tokenCheck` middleware does that work before her code runs. It attaches the access token to the request object as `req.headerConfig`:

```javascript
req.headerConfig = {
  headers: {
    Authorization: `Bearer ${token}`
  }
};
```

The route handler then passes `req.headerConfig` along when it makes the Zoom API request:

```javascript
const ZOOM_API_BASE = 'https://api.zoom.us/v2';

const response = await axios.get(
  `${ZOOM_API_BASE}/users/${req.params.userId}`,
  req.headerConfig
);
```

Because the object already has the shape of an axios request config with a bearer header, Aiko's handler contains no token logic. It only needs `tokenCheck` applied to its route, as in `app.use('/api/users', tokenCheck, require('./routes/api/users'))`.